**Aggregating Office agents token cost with other Anthropic products**

One OpenTelemetry collector can total token cost across Anthropic products by grouping on `service.name`, whose value for Office agents is `office-agent`. This works because Office agents report usage in the same shape as the `*.token.usage` counters of other products. Each `agent.stream` span gets one event for every token type with a non-zero count, giving `token_usage.token_count`, `token_usage.model` and a `token_usage.type` of `input`, `output`, `cacheRead` or `cacheCreation`. The event's name is `office_agent.token.usage`. Claude Enterprise and direct-provider deployments (Bedrock, Vertex AI, gateway) can export it to a custom collector.